After the last tool round, a Python program still has to pull a readable answer out of the final Claude Fable 5.1 response, whose `content` is a list of blocks. The answer is taken from the first block of type `"text"`, and other block types are skipped. If no text block exists, the result is an empty string. One expression built on Python's `next` with a default value handles both cases:

```python
answer = next((block.text for block in response.content if block.type == "text"), "")
```